An SSH remote session in Claude Desktop on Windows can fail or time out with an error that points to the network or the host even though a blocked program is the real cause. This happens when the OpenSSH client starts but a firewall or endpoint security product keeps it off the network, and the app's built-in SSH client doesn't take over in that case. The program to allow is `ssh.exe`: give it outbound access wherever Claude Desktop has it.